**Q: Our managed `PostToolUse` hook rewrites tool output, and now Claude reports an error that the rewrite couldn't be used. What changed?**

This is a change in Claude Code 2.1.334. For managed `PostToolUse` hooks, when a tool can't use the rewrite a hook returns, Claude now gets an error that says so. To keep the rewrite, have the hook return the tool's own output shape. In practice, check what shape the affected tool produces and make the hook's rewritten result match it. The change in 2.1.334 was stated for managed `PostToolUse` hooks specifically.